Each morning Daniel restarts his notebook and waits while his customer support articles are converted into vectors again. The same test questions also go to the embedding service on every run.

The Python class `SummaryIndexedVectorDB` in the Claude Cookbook guide on retrieval augmented generation (RAG), published July 2, 2024, addresses both problems. A dictionary named `query_cache` remembers the embedding of each query, which makes repeated queries more efficient:

```python
if query in self.query_cache:
    query_embedding = self.query_cache[query]
else:
    query_embedding = self.client.embed([query], model="voyage-2").embeddings[0]
    self.query_cache[query] = query_embedding
```

For persistence, the database is saved to disk as a pickle file whose path includes the database name:

```python
self.db_path = f"./data/{name}/summary_indexed_vector_db.pkl"
```

When that file already exists, `load_data` loads it rather than embedding the documents again, so Daniel's later sessions start quickly.